**Reviewing Claude Tag's output**

Claude Tag posts its results in a Slack thread, and you should read them before you use them, in proportion to what's at stake. A summary can be skimmed. Something going to a customer, or something that changes a system, gets a careful read. When a result needs checking, ask Claude to show its work in the same thread.